**Any business numbers for Descript's Underlord? Conversion, adoption?**

Descript reported both. On conversion, users who engaged with Underlord, its Claude-powered AI agent for video editing, had 46% higher free-to-paid conversion than otherwise active free users who did not engage with it. Note the comparison group: free users who were active in the product but did not use the agent. On adoption, over 30% of all Descript projects were using Underlord at some point in the project lifecycle at the time of Anthropic's Descript case study.